**I'm new to the Anthropic Terraform provider. Is there some way to control where my agent's web fetching tool gets its links from, as opposed to which domains it can reach?**

Yes, that is the job of `url_sources`. In the `anthropic_beta_agent` resource, the block `tools.agent_toolset_20260401.configs.web_fetch.url_sources` sets which sources contribute URLs that the web_fetch tool may fetch. It has three optional attributes:

- `client_tool_results` covers URLs in the results of custom tools.
- `server_tool_results` covers URLs in the results of the web_search and web_fetch tools.
- `user_input` covers URLs in the text of user messages.

All three default to "all", and omitting `url_sources` allows every source. Domain filtering is handled by other `web_fetch` attributes, `allowed_domains` and `blocked_domains`.